**Moving binder design from one GPU to a cluster**

A team that wants to scale binder design beyond one GPU machine does not need administrator rights on its cluster. Either a Slurm partition with GPUs will do, or a Kubernetes namespace that has a GPU node pool and lets the user create Jobs, Pods and a PersistentVolumeClaim. The Binder Gauntlet guide in `anthropics/life-sciences` calls this cluster path Route B and points to `cluster/README.md` for the precise list of what the cluster must provide.